The swimlane toggle in the board view of the Canopy build plan offers None, Assignee and Epic. Swimlanes are horizontal dividers that group cards; each can be collapsed or expanded, shows an issue count, and there is an "Unassigned" or "No Epic" section. The same board header has an active sprint selector when there are multiple sprints, a filter dropdown (Assignee, Type, Priority, Label), board settings and a fullscreen toggle. The plan specifies Canopy, a JIRA-like app, and lives in Anthropic's archived repository anthropics/riv2025-long-horizon-coding-agent-demo.